A written persona can capture six things beneath its name and one-line description: who the person is; what they are trying to accomplish, including goals, jobs to be done and how they measure success; how they use the product; their key pain points, meaning the top 3 frustrations or unmet needs plus any workarounds; what they value, including what would make them switch or churn; and 2-3 verbatim representative quotes. That layout is the persona template supplied by the synthesize-research skill in Anthropic's product-management plugin.